Learning Commons is a plugin for Claude, listed in the Claude marketplace at claude.com/marketplace/plugins/learning-commons-knowledge-graph. Its listing sums up its subject in one line: "K-12 standards, skills, and learning progressions." K-12 refers to schooling from kindergarten through twelfth grade. The listing page carries an "Add to Claude" link for connecting the plugin.